**Q: One Cowork cloud session shows three different `user.id` values in our logs. I thought that ID was fixed per device. Did three people use the session?**

Several values don't imply several people. In Cowork's OpenTelemetry events (Team and Enterprise plans), `user.id` is an anonymous device or installation identifier, but sessions that run in the cloud treat it differently. There it is a random value, derived from neither the user's account nor their device. It can change whenever the session stops running and then resumes, which can happen between prompts, for example after a task sits idle. The resumed session keeps its `session.id`, so one session's events can carry multiple `user.id` values. For per-user grouping of cloud events, rely on `user.account_uuid`, which first-party deployments export.